**Annotated listing: one C# program, from namespaces to a summary request**

The program below uses the Anthropic C# SDK to store a PDF with the Claude Files API and then ask `claude-opus-5-6` to summarize it. It sends no beta header, which works on SDK 12.41.0 and later.

```csharp
using System;
using System.Collections.Generic;
using System.IO;
using Anthropic;
using Anthropic.Core;
using Anthropic.Models.Files;
using Anthropic.Models.Messages;

AnthropicClient client = new();                                   // (1)

FileMetadata meta = await client.Files.Upload(new FileUploadParams
{
    File = new BinaryContent                                      // (2)
    {
        Stream = File.OpenRead("doc.pdf"),
        FileName = "doc.pdf",
        ContentType = new("application/pdf"),
    },
});

var message = await client.Messages.Create(new MessageCreateParams
{
    Model = "claude-opus-5-6",
    MaxTokens = 1024,
    Messages =
    [
        new UserMessageParam
        {
            Content = new List<ContentBlockParam>                 // (3)
            {
                new DocumentBlockParam { Source = new FileDocumentSource { FileID = meta.ID } }, // (4)
                new TextBlockParam { Text = "Summarize this document." },
            },
        },
    ],
});
Console.WriteLine(message.ID);
```

Four of the directives at the top belong to the SDK: `Anthropic`, `Anthropic.Core`, `Anthropic.Models.Files`, where the Files API types live, and `Anthropic.Models.Messages`.

1. One `AnthropicClient` serves both calls. `client.Files` handles the upload and `client.Messages` handles the request to the model.
2. `BinaryContent` is the type that the `File` property expects. A `Stream` or a `byte[]` would convert to it implicitly. It is spelled out here because explicit construction is the way to supply a file name and a content type.
3. The user turn holds a list of two content blocks: a document block for the PDF and a text block for the instruction.
4. This line joins the two halves of the program. The upload returned a `FileMetadata`, the record describing the stored file, and its `ID` becomes the `FileID` of a `FileDocumentSource`. The request points at the PDF by that identifier.